Fantasy football managers argue with every trade suggestion. So the developer of a Rust league companion plans a "why this trade?" drawer holding a condensed account of Claude's reasoning, and considers a second request just to produce it.

Extended thinking in the Claude API has a display mode for this. In the Rust SDK (the `anthropic` crate, in beta), the mode is chained onto the adaptive thinking config with `.display(...)`, and `ThinkingDisplayMode::Summarized` asks for summarized thinking. Both types come from `anthropic::types::messages`:

```rust
use anthropic::types::messages::{ThinkingConfigAdaptive, ThinkingDisplayMode};

let params = params
    .thinking(ThinkingConfigAdaptive::new().display(ThinkingDisplayMode::Summarized));
let message = client.messages().create(params).await?;
```

The drawer can be filled from `block.thinking` on each `ContentBlock::Thinking` in `message.content`. Whether a thinking setting is accepted depends on the model in the request.